**Q: I restarted VS Code and my Claude chat in the sidebar was gone, but my coworker's always comes back. What's different?**

It likely comes down to where the chat panel sits and how recently it was used. In the Claude Code VS Code extension, a conversation in an editor tab returns along with its tab after a window reload or a VS Code restart. A conversation in the sidebar returns only if you sent a message, or Claude finished responding, within the last 10 minutes.

When the sidebar conversation doesn't reappear, resume it yourself. Click the **Session history** button at the top of the chat panel and select the conversation.